**Binding the Vault role for the `kubernetes` method**

The `kubernetes` method makes a self-hosted Claude Managed Agents server log in to HashiCorp Vault with its pod's service account token. It is meant only for your own Kubernetes install and doesn't work with the server Helm chart.

```yaml
secret_store:
  type: hashicorp_vault
  address: https://vault.internal:8200
  prefix: cma-server/prod/
  kubernetes: { role: cma-server }
```

Bind the Vault Kubernetes role to the server's namespace and service account. Don't bind it to `cma`, which is the sandboxes' namespace.